**Incident review: a nightly report job that saved too little and named it badly (Claude Managed Agents, Java)**

*Summary.* A scheduled Java job ran a Managed Agents session each night and copied the session's files to disk. On some nights a report was absent from the folder. Separately, reviewers noticed that local paths were built from names the team had never chosen.

*Missing report.* The job listed files the instant the session went idle. Output files can take a few seconds to be listed by `client.beta().files().list(...)` after that point, so an immediate listing may be incomplete. The job now lists again when an expected file is absent.

*What the listing holds.* The request was correctly scoped:

```java
var page = client.beta().files().list(FileListParams.builder()
    .scopeId(session.id())
    .addBeta("managed-agents-2026-04-01")
    .build());
```

`scopeId` limits results to one session, and `addBeta` sends the `managed-agents-2026-04-01` beta. The result covers mounted input files as well as outputs, so a non-empty page was no proof that the report had arrived. Entries are now checked with `entry.downloadable().orElse(false)` before any download.

*Local names.* The job wrote to a path made from `entry.filename()`, a value picked by the agent or the uploader. It now saves by file ID and only logs the name:

```java
try (var download = client.files().download(entry.id())) {
    Files.copy(download.body(), outDir.resolve(entry.id()), StandardCopyOption.REPLACE_EXISTING);
}
System.out.println(entry.id() + " " + entry.filename());
```

The download is opened in try-with-resources. Because `REPLACE_EXISTING` overwrites a copy that is already there, a second pass over the same entries replaces what the first pass wrote.